**Q: I run sales enablement and also end up handling our trade show materials. Could the Moda plugin for Claude cover the documents and the printed pieces, or is it only slides?**

It covers both, according to Moda's listing in the Claude marketplace. On the document side, the plugin can create sales one-pagers, ebooks, reports, and proposal PDFs. On the print side, it can create flyers, posters, and event collateral, which the listing describes as print-ready. That means a one-pager for your sales reps and a poster for your booth both fall within what Moda says Claude can produce with it. Presentations are just one category among the several that the listing names.